Beyond language registries, `allow_package_managers` set to `true` opens code and container hosts to a `limited` Claude Managed Agents (beta) sandbox. The code hosts are `github.com`, `api.github.com`, `codeload.github.com`, `raw.githubusercontent.com`, `objects.githubusercontent.com`, `release-assets.githubusercontent.com`, `gitlab.com` and `bitbucket.org`. The container hosts are `registry-1.docker.io`, `auth.docker.io`, `production.cloudflare.docker.com`, `download.docker.com` and `ghcr.io`. Anthropic can change this list. The environment grants access per host rather than per operation, which means the sandbox can upload to these hosts as well as download, `git push` being one example.